**Briefing: App Coverage of the Zapier Connector for Claude**

The Zapier connector's listing in the Claude marketplace sorts the apps it names by job, under the heading "Do it now, by job." This briefing follows those groups.

**Leads and CRM.** Claude can add contacts and deals, or update them, in six named customer relationship management (CRM) systems: HubSpot, Salesforce, Pipedrive, Follow Up Boss, HighLevel and Zoho CRM.

**Social and ads.** Publishing is listed for Facebook Pages, Instagram, LinkedIn, Pinterest and Google Business Profile. YouTube, Google Ads and Google Analytics belong to this group as well.

**Messages.** The listing gives three clusters: Gmail, Outlook and Mailchimp; Slack, Teams, Telegram and Discord; and Twilio, SMS and WhatsApp.

**Finance and operations.** The named apps are QuickBooks Online, Xero, Stripe, Shopify, Square and Jobber.

**Files and tasks.** Ten apps appear here: Google Sheets, Airtable, Notion, Google Drive, OneDrive, Dropbox, Asana, Trello, ClickUp and monday.com.

**Webhooks.** Webhooks by Zapier handles GET or POST requests.

**Other named apps.** A separate line, outside the job groups, adds Tally, Squarespace Forms, Wix, Gravity Forms, Webflow, Calendly, Buffer, RingCentral, Google Calendar and Google Docs.

Google products are spread across the list. Google Business Profile, Google Ads and Google Analytics sit under social and ads, Gmail under messages, Google Sheets and Google Drive under files and tasks, and Google Calendar and Google Docs among the additional apps.